The `ultracode` settings key, which starts Claude Code sessions with Claude planning a workflow for each substantive task, is one that Claude Code reads but never writes. Session-level controls leave it untouched. `/effort ultracode` turns ultracode on for the current session only. `/effort ultracode off`, which requires Claude Code v2.1.284 or later, turns it off for one session when the key is `true`. The `--effort ultracode` flag also enables it for one session, at `xhigh` effort.